# How to deploy one local MCP server to Windows, macOS and Linux

These steps apply to a `stdio` (local command) entry in the `managedMcpServers` key of Claude Desktop on 3P.

1. **Put the Windows values in the entry itself.** Older versions ignore `platformOverrides` and run the entry's values, and they and some later versions drop a local entry lacking its own `command`. Keep this layout until every device is updated.

2. **Add overrides for the other systems.** `platformOverrides` accepts `win32`, `darwin` and `linux` blocks. On the matching system each setting replaces the entry's, and anything left out is inherited.

```json
{
  "name": "inventory",
  "transport": "stdio",
  "command": "C:\\Acme\\inventory.exe",
  "args": ["--mode", "read"],
  "platformOverrides": {
    "darwin": { "command": "/opt/acme/inventory" },
    "linux": {
      "command": "/usr/local/bin/inventory",
      "args": ["--mode", "read", "--verbose"]
    }
  }
}
```

The `linux` block repeats `--mode` and `read` because lists and maps are replaced rather than merged. macOS keeps the entry's `args`.

3. **Use only the settings that can be repeated.** For a `stdio` entry these are `command`, `args`, `env`, `envHelper` and `envHelperArgs`. A remote or web search entry can repeat `headersHelper` and `headersHelperArgs` instead, and `headersHelper` belongs in an override only when the entry sets it too.

4. **Check every block.** One mistake under a single operating system drops the server on all of them.

5. **Add a small icon if wanted.** The `icon` string takes a PNG or JPEG as a base64 data: URI of up to 4,096 characters, and a PNG of 48 by 48 pixels or less works well. Size matters on Windows, where Group Policy stores the entire `managedMcpServers` list in a single value capped at 65,535 characters.